**Q: Am I right that the PR Review Toolkit's review is meant to be run before I open the pull request, despite the command being called `review-pr`?**

Yes. The tips in the `/pr-review-toolkit:review-pr` command say to run it early, "Before creating PR, not after". The same tips offer three more pieces of advice. Fix high-priority issues before lower-priority ones. Re-run the review after making fixes, to verify that the issues are resolved. When you already know the concern, target specific review aspects; for example, this run covers only test coverage and error handling:

```
/pr-review-toolkit:review-pr tests errors
```